**Pre-launch checklist for a tool-using agent on the Claude API**

Work through these items before shipping an agent that calls tools over many steps.

**☐ Adaptive thinking is enabled.** Multistep tool use, complex coding and long-horizon agent loops are the workloads that adaptive thinking is recommended for. In this mode Claude determines for itself when to reason and how much, going deeper on harder queries and at higher effort levels. It is supported on Claude 4.6 and later models and on Claude Mythos Preview:

```json
"thinking": {"type": "adaptive"}
```

**☐ The prompt asks for reflection after tools run.** Thinking pays off most in complex multistep reasoning and in looking back at tool output. Your prompt can shape it before the reply and also between tool calls, which is called interleaved thinking. One sample instruction:

```text
After receiving tool results, carefully reflect on their quality and determine optimal
next steps before proceeding. Use your thinking to plan and iterate based on this new
information, and then take the best next action.
```

**☐ You have decided how parallel the agent should be.** Claude's latest models already run independent tool calls together with a high success rate and no prompting. A `<use_parallel_tool_calls>` block that asks for every independent call at once can lift that to about 100 percent. Keep its two safeguards: calls whose parameters depend on an earlier call's result go one after another, and parameters are never filled with placeholders or guesses.

**☐ On Claude Fable 5.1, the parallel instruction repeats.** In long agent loops on this model, send the parallel-calls instruction as a turn-scoped system message following each round of tool results.